"Why doesn't `.stream()` exist here?" asks a Go engineer at a logistics firm, who copied the method name from a colleague's Python snippet while building a route-summary service on Claude.

The Anthropic SDK's streaming call for the Messages API is named `.stream()`, as in Python's `client.messages.stream()`, except in five languages:

| Language | Streaming call |
|---|---|
| Go | `.NewStreaming()` |
| Java | `.createStreaming()` |
| C# | `.CreateStreaming()` |
| PHP | `->createStream()` |
| Rust | `.create_stream()` |

The engineer needs `.NewStreaming()`. Under every name, the call does the same job: it keeps the HTTP connection alive with server-sent events while the response is delivered. That matters for long route summaries, because the SDK requires streaming for requests with large `max_tokens` values to avoid HTTP timeouts. Java and C# differ only in the capital letter.